**How to pull usage and cost data on Claude Models on Google Cloud (Anthropic managed)**

Most of the Admin API, Anthropic's interface for managing an organization in code, is not offered on Claude Models on Google Cloud (Anthropic managed). Usage and cost reporting is callable, and these steps set it up.

1. **Use Google Cloud credentials.** An Admin API key does not work on this platform, so leave it out of the job's configuration.
2. **Get the right role.** The caller needs `roles/claude.admin`. No other predefined role grants the permissions for these reporting endpoints.
3. **Target the organization-level base URL.** All of the reporting calls below are sent through it.
4. **Choose the report.** The usage and cost analytics endpoints (beta) are `GET /v1/organizations/analytics/usage` for token and request counts and `GET /v1/organizations/analytics/cost` for USD. The legacy usage report, `GET /v1/organizations/usage_report/messages`, is available as well. A legacy cost report does not exist here, so a job that relied on `GET /v1/organizations/cost_report` has to switch to the analytics cost endpoint.
5. **Do the rest in the Claude Console.** Workspaces are managed there, and CMEK keys (customer-managed encryption keys) are registered, verified and attached there.

Teams that also run on Claude Platform on AWS should not copy this list across. AWS has neither legacy report, and it also lacks endpoints for members, workspace members, invites, API keys and rate-limit reports. What it does offer through the API is workspaces, CMEK external keys, telemetry destinations, and usage and cost analytics.